Yesterday Ravi, a QA engineer, gave Claude Code a repository address and the plugin was installed right away. Today he tries another repository and gets a list of names instead. He suspects something broke.

Nothing did. In a Claude Code terminal session (v2.1.337 or later), the result of `/plugin install` with a git address depends on how many plugins the repository holds. With a single plugin, Claude Code installs it at user scope, which enables it for Ravi in every project on his machine, and then runs `/reload-plugins`.

With several plugins, Claude Code shows their names, and Ravi installs the one he wants by naming it and its marketplace, the catalog that lists it:

```text
/plugin install <plugin>@<marketplace>
```

Installing from a git address has no confirmation step, so he clones the repository and reads the source beforehand.